**Printing escape sequences reliably from a Claude Code status line in Bash**

A clickable repository link in the Claude Code status line depends on the backslash sequences `\e` and `\a` being interpreted when the Bash script prints them, since they form the OSC 8 codes that wrap the link text. `echo -e` handles backslash escapes less dependably from one shell to another. The more reliable choice is `printf` with the `%b` format. With the URL in `REMOTE`, the label in `REPO_NAME` and the model name in `MODEL`, the line is:

```bash
printf '%b' "[$MODEL] 🔗 \e]8;;${REMOTE}\a${REPO_NAME}\e]8;;\a\n"
```